**Claude Code GitHub Actions fails with a cloud provider. Where do I start?**

*Run is broken. Using our own cloud account, not the Claude API. What usually causes it?*

Sort the failure into one of two groups, since that's where runs on Amazon Bedrock, Google Cloud's Agent Platform or Microsoft Foundry usually break.

1. **Authentication errors.** These are usually a misconfiguration of OpenID Connect (OIDC), the token mechanism the workflow signs in with. Verify the `id-token: write` permission, the repository condition in your cloud's trust configuration, and the secret names.
2. **Trigger and CI problems.** These act just as they do when the action calls the Claude API, so use the troubleshooting section of the main Claude Code GitHub Actions page and the `anthropics/claude-code-action` FAQ.